"What's not included" is, according to the proposal-builder skill in Anthropic's Small Business plugin, the most valuable section of a proposal. The skill's reasoning is that scope disputes are where service businesses lose money, and that such disputes begin with what nobody wrote down. The list should cover anything a reasonable customer might assume is part of the job. The skill's HVAC example includes these lines:

```
  - Ductwork replacement or modification beyond reconnection
  - After-hours or weekend labor
```